**Pointing a workspace at your own bucket in the Console**

Keeping a workspace's Sealed Safety Data in your own Google Cloud Storage bucket can be arranged in the Claude Console on the Data retention page for that workspace. The sequence is to choose a card, choose a bucket, and save. Anthropic may refuse the bucket at the save step, and in that case the Anthropic account team should hear from you before a different bucket gets connected. The card is labeled **Enterprise Frontier Safeguards**, a beta feature, and the bucket is chosen under **Sealed Safety Data storage**.